The owner of a two-chair dental practice wants an automated receptionist for after-hours calls. Before it talks to real patients, she wants to hear how it handles a few tricky questions, and she does not want to ring anyone's phone while she experiments.

With the Speko plugin connected, Claude can build a voice agent, which is an automated caller or answerer that speaks on the phone. Claude can then test that agent in a simulated conversation. Speko's listing notes that no phone rings during such a test, so the trial happens entirely in simulation. She describes the receptionist she wants, asks Claude to build it in Speko, and then asks for a simulated conversation in which a caller raises her awkward questions.